**Turning off the API token check in the MCP Inspector**

Requests to `/api/*` on the MCP Inspector's web backend normally go through a token check. Removing that check completely is done by setting `DANGEROUSLY_OMIT_AUTH` to `true` or `1`, and a value such as `yes` does not disable it. Because this backend launches processes and keeps OAuth tokens, whoever reaches it gains control of it. For that reason, the variable must never be set together with `DANGEROUSLY_BIND_ALL_INTERFACES`, which allows the backend to bind a wildcard host such as `0.0.0.0`.